A freelance designer has a picture of her signature saved on her computer and wants it on the last page of a client's estimate, with her studio logo on the first page. In the view-pdf skill of Anthropic's pdf-viewer plugin, the `image` annotation type is used for signatures, initials and logos. Its `imageUrl` property accepts a local file path or an HTTPS URL, but not data: URIs, so the path to her saved file works. The `x`, `y`, `width` and `height` properties are optional, and dimensions are auto-detected if omitted. She can also drag and drop images directly onto the viewer herself. The skill warns that this places a visual signature image, not a certified or cryptographic digital signature.